**Since the Sprinto plugin is in the Claude marketplace, Anthropic has verified that its tools work, right?**

No. The Sprinto plugin's marketplace listing carries this warning: "Only use plugins from developers you trust. Anthropic does not control which tools developers make available and cannot verify that they will work as intended or that they won't change." So the set of tools, such as `action__ADD_POLICY` or `action__APPROVE_RISK_V2`, is not under Anthropic's control, and Anthropic can't confirm how they behave or that they will stay the same. The listing leaves it to you to decide whether you trust the developer before using the plugin to manage audits, controls, risks, vendors, policies or evidence.